**Briefing for administrators: logins, accounts and Slack access in Claude Code 2.1.341 and 2.1.345**

**Gateway tokens.** Claude Code 2.1.341 added `customHeadersHelper`. The setting names a command that adds HTTP headers to model requests, and it is meant for gateways that need a short-lived token.

**Saved logins in the sandbox.** From 2.1.341, commands that run in the sandbox can't read saved SSH, cloud or similar logins by default. There are two ways to restore access:

- `sandbox.filesystem.allowRead` allows a single login.
- `sandbox.credentials.preset` set to `"none"` allows all of them.

Claude Desktop was treated differently. Hiding was paused there, apart from two cases: telemetry is off, or a third-party provider is in use and Claude Code's own settings turn on the sandbox. An admin who wants to keep access sets the preset to `"none"` in managed settings. Unless `parentSettingsBehavior: "merge"` is present, any setting placed there turns the sandbox off.

**Sessions that belong to someone else.** A change that was rolling out in 2.1.341 makes `claude -p` stop before it continues a session from another account or API key. The flag `--allow-account-switch` or the variable `CLAUDE_CODE_DISABLE_ACCOUNT_DIALOG=1` lets it go on.

**Claude Tag in Slack.** Its admin settings gained a read-only level for github.com repositories in 2.1.341. At that level Claude can read a repository from Slack, but pushing and commenting are unavailable. With 2.1.345, Claude Tag left beta and became generally available on Team and Enterprise plans.